**I'm brand new to tinysend and just hooked it up to Claude, but I haven't made a single newsletter yet. Is there anything in the plugin for someone in my spot?**

There is: the Tinysend plugin on the Claude marketplace includes a skill called `tinysend-onboarding` for getting started. It is meant to be used when a person first connects tinysend or asks what it can do. The skill directs Claude to find the newsletters that the connection may use. When there are none, as in your case, it has Claude offer to start one. It also tells Claude to say what sending does. Ongoing work like editing drafts or importing subscribers belongs to the plugin's other skill, `tinysend-newsletters`.